**`Recording_DiskFull`**

`Recording_DiskFull` is the value of the Zoom Meeting SDK's `RecordingStatus` enum that signals a disk full error. Local recording on Windows saves meeting video and audio to the local disk as MP4 files, and the recording will stop if that disk is full. For this reason the local-recording guide in the partner-built Zoom plugin, part of Anthropic's knowledge-work-plugins repository, advises monitoring for the status.